# Questions about the working folder in Brand Voice's enforce-voice command

The enforce-voice command belongs to Brand Voice, a Tribe AI plugin for Claude Cowork. Several of its instructions concern the working folder, the folder that a user selects for a session.

**When does Claude check for the folder?**
Before anything else. The command labels the check a "MANDATORY FIRST STEP" that precedes both loading guidelines and processing the content request. With no folder selected, Claude is to stop, deliver a warning and hold until the user confirms.

**What does the warning say?**
It opens: "You don't have a working folder selected. Without one, I can't load saved guidelines from a previous session, and any guidelines generated in this conversation won't be saved for future sessions either."

**Can the user continue without a folder?**
Yes. The warning asks the user to select a working folder and re-run the command, but it also allows proceeding anyway, on the condition that "guidelines will only be usable in this session".

**How does the folder figure in finding guidelines?**
It is the second place searched. Claude first checks whether guidelines were generated earlier in the conversation and stops there if they were. Otherwise it looks for `.claude/brand-voice-guidelines.md` in the working folder, a step that is skipped when no folder is set.

**Why not resolve that path from the agent's own directory?**
In Cowork the agent's current working directory is a plugin cache directory. For that reason the command tells Claude not to use a relative path from there and to check inside the user's working folder.